**Who fixes it? Routing CMEK setup problems to the right owner**

Setup of customer-managed encryption keys (CMEK), the keys an organization provides for Claude from AWS KMS, Google Cloud KMS, or Azure Key Vault, can stall in several places. Sorting the symptom by who can act on it saves a round of messages.

**The person at the screen.** When the Data retention page of the Claude Console has no **Encryption keys** section, the first thing to check is the dropdown menu at the top of that page. It has to be set to **Organization**.

**Whoever manages roles.** With **Organization** selected and the section still absent, one remaining explanation is that the signed-in user's role doesn't include it.

**The Anthropic account team.** The other remaining explanation is that CMEK isn't turned on for the organization. Turning it on is the job of the organization's Anthropic account team.

**Whoever sets workspace retention.** Two symptoms belong here. A workspace may lack the **Encryption key** setting, which only a data-retaining workspace has. Or an organization on legacy zero data retention (Legacy ZDR) may be refused when attaching a key, since a key requires a workspace that retains data. Selecting **Standard data retention** for the workspace is the first step in both cases.

**The key's administrator.** On claude.ai, the message "The encryption key couldn't be added." means the check on the key failed. The cause lies among the verification failures for the service that holds the key. Examples include a wrong `org_uuid` condition on AWS KMS, a disabled primary key version on Google Cloud KMS, and a wrong organization tag on Azure Key Vault.